# Design note: planning team work around Claude Tag threads

This note describes how Claude Tag, which runs Claude Code sessions from Slack, ties sessions to threads and how a team can arrange its work to match.

**The thread is the unit of work.** A session starts when someone tags `@Claude` in a thread with a task, and it stays attached to that thread. Replies in the same thread carry the session forward. The `--continue` flag and the `/resume` command that Claude Code users run in the terminal have no role here. Follow-ups on a task belong in its original thread.

**Parallel work uses separate threads.** Every thread has its own session and its own sandbox, the environment where Claude does the work. Two tasks that should run side by side get two threads, much as they would get two terminal tabs in Claude Code.

**The conversation outlasts the sandbox.** After a quiet period, Claude Tag releases a session's sandbox. The conversation is still in the Slack thread, and a later reply picks the session up again. This has a limit: a reply continues the session only for as long as the session is kept.

**Approvals are arranged ahead of time.** Claude Code in the terminal shows permission prompts that the user answers in the moment. Sessions in Claude Tag run in auto mode, in which Claude's permission checker reviews every action and is able to stop it. Routine actions are pre-approved by an admin through auto mode allow rules. A team that knows which actions its tasks repeat can bring that list to an admin before assigning the work.